**A Go poller that delegates to `HandleItem()`**

Consider a Go program that polls a self-hosted Claude Managed Agents (beta) environment with `environments.NewWorkPoller()` and passes every claimed item to `HandleItem()` on an `EnvironmentWorker`. That method already posts the stop signal for the item, so the poller's automatic stop should be disabled. In Go, give `AutoStop` the value `param.NewOpt(false)`. A Python loop calling `handle_item()` uses `auto_stop=False`, and a TypeScript loop calling `handleItem()` sets `autoStop` to `false`.